One team runs `claude-haiku-5-5` through the Claude API while another runs `claude-opus-4-8` through a cloud provider, and both ask whether their managed agent harness has left beta. It has not, in either case. Claude Managed Agents lists beta status for all models across the Claude API, Amazon Bedrock, Claude Platform on AWS, and Claude Models on Google Cloud (Anthropic managed). Expect some differences in features and session behavior on the last three compared with the Claude API.